Plugins in Claude can be customized, and they can also be built from scratch. In Claude Cowork, plugins are used for research, documents, and browser tasks when you delegate multi-step work. Claude Academy covers each route in its own tutorial: a 6-minute one on how to customize plugins and a 15-minute one on how to build a plugin from scratch.